**Q: We're taking our members-only Sign in with Claude app public, and it was never reviewed. What's the order of operations?**

For an OAuth app that Anthropic hasn't approved, the option available under **Who can link** on the **Settings** tab is **Test users only**. Before you save, add up to 10 members under **Test users**, since opening the app can stop members from signing in until approval. Then save and publish the app for review.

An app that Anthropic has already approved gets a different option, **Any Claude user**, which requires the homepage to be on a proven domain, one whose control you've shown through DNS. Both paths are in the Claude Console and belong to the Sign in with Claude beta.